**Full control over an agent's instructions (Claude Agent SDK for TypeScript, 0.1.0)**

To put agent behavior entirely in developers' hands, release 0.1.0 of the TypeScript Claude Agent SDK stopped supplying the Claude Code system prompt by default. An application that depended on that prompt needed to request it explicitly from then on. Prompt configuration was simplified in the same release: code that had used `appendSystemPrompt` or `customSystemPrompt` moved to one merged field named `systemPrompt`.